**Early returns in `VideoCanvasManager::SubscribeToUser()`**

`SubscribeToUser()` subscribes to a remote participant's video in the Zoom plugin's Windows Video SDK example, but it first applies three checks. It returns without subscribing when the user pointer is null, when the user is already in `m_userWindows` (the map from user to window), or when the user's video is not on. The video check uses an `IZoomVideoSDKRawDataPipe*` obtained from `user->GetVideoPipe()`.

```cpp
if (!user) return;

// Skip if already subscribed
if (m_userWindows.find(user) != m_userWindows.end()) {
    return;
}

// Check if video is on
IZoomVideoSDKRawDataPipe* pipe = user->GetVideoPipe();
if (!pipe || !pipe->getVideoStatus().isOn) {
    return;
}
```